An orchestra's librarian agent was refused by the sheet-music MCP server's authorization server. The developer has since corrected the agent's access there and keeps opening fresh sessions, which still fail.

The agent relies on a workload authorization grant (`wag` credential), a Claude Managed Agents beta feature in which Anthropic signs a short-lived grant and trades it for an access token. Ordinarily, sending the session another message retries after a failure. A refused grant is different: Anthropic backs off before sending another, and new sessions are subject to the same backoff.

She can wait and retry, or replace the credential to request a new token immediately. Replacing means archiving or deleting the `wag` credential and creating a new one. She should note its current values first, because an archived one shows no `scope`, `aud_tenant` or `issuer`.